**Questions and Answers on the Claude for Financial Advisors Plugin and Its Partner Connectors**

*How many partner connectors did Anthropic announce for Claude for Financial Advisors?*
Eleven. Anthropic reported the number in a changelog entry on claude.com headed "11 partner connectors for Claude for Financial Advisors."

*Are these connectors part of the plugin, or are they entries in the directory?*
They are both. In Anthropic's wording, the connectors "are listed in the connector directory and included in the Claude for Financial Advisors plugin." A person browsing the Claude connector directory and a person looking at what the plugin includes would come across the same eleven partner connectors.

*Which subjects do they address?*
Anthropic says that the group spans areas such as meeting context, planning, alternatives, fund data and research.

*Does that list of subjects describe everything the connectors do?*
The changelog does not present it that way. Its phrase "areas such as" offers the five subjects as examples of what the eleven connectors in the Claude for Financial Advisors plugin cover, so the list should be read as illustrative.